The internal-investigation skill of the employment-legal plugin, in Anthropic's claude-for-legal repository, holds that internal investigations fail in two ways. Coverage gaps are sources that were never gathered, and synthesis gaps are evidence that was gathered but never connected. The skill is built to handle both: it tracks what has and hasn't been gathered, processes document dumps to surface what matters without burying the attorney, and maintains a structured log that can become a privileged memo at any point.